Mythos coverage on Amazon Bedrock consists of Claude Mythos 5.1 and Claude Mythos 5, while Amazon Bedrock (bedrock-runtime), a separately listed platform, covers Claude Mythos 5.2 and Claude Mythos 5.1. The coverage in question is for classifier refusals in the Messages API, which happen when a safety classifier declines a request and the response reports `stop_reason` as `refusal`. Both platforms name two Mythos models, and the pairs overlap only in Claude Mythos 5.1.